# Questions and Answers: What Hostinger's Product Lead Says About Claude

Dainius Kavoliunas is Head of Product for Hostinger Horizons, the website and app builder that Hostinger built on Claude. The views below are his and his team's, as reported in Anthropic's case study, which does not identify a Claude model version.

**How did Claude compare with other models?**
Kavoliunas said that, quality-wise versus other models, the team was "blown away by the detail and scope of what Claude makes possible from a single API call." The team also found that Claude's ability to understand complex, multi-step instructions let them deliver results with near zero technical overhead for users.

**Was the integration difficult?**
He said it was not. Bringing Claude family models into Horizons "was a breeze," in his words, and he credited the API documentation with making it simple, clear and fast to get started.

**What changed for Hostinger's own development work?**
According to Kavoliunas, integrating Claude significantly accelerated the feature development cycle for Horizons. Since the model understands complex instructions with multiple steps, the team can prototype and deploy new application templates when users ask for them. He called this a major competitive advantage for Hostinger.

**What example shows the effect on customers?**
A freelance graphic designer described a minimalist portfolio site with a shop for art prints. Claude helped Horizons generate an e-commerce site within minutes, including a product gallery and an integrated payment gateway. Kavoliunas said the designer launched the business in a single afternoon and saved what would have been thousands of dollars and weeks of work with a traditional developer.